# Design note: parallel subagents in git worktrees with Claude Code

**Goal.** A developer runs a local terminal session of Claude Code and has subagents work in isolated git worktrees, which are separate working folders of the same repository. Four behaviors from Claude Code 2.1.326 (November 16, 2026) shape the design.

**Shared branches.** Subagents isolated in a worktree were changed to refuse some git commands in Bash that can rewrite branches shared with the user's checkout. The refusal applied in any repository. Sessions were not affected, so this design assigns branch-rewriting steps to the session and keeps subagents on their own work.

**Cleanup order.** The `ExitWorktree` tool began refusing to remove a worktree while a background subagent or shell command may still be running in it. The exception is a call in which Claude passes `discard_changes`. The design therefore waits for background work to finish before asking Claude to remove the worktree.

**Extra folders.** When the session needs a folder outside the project, the developer adds it with `--add-dir` at launch or `/add-dir` later. In local terminal sessions both began showing the trust prompt for a folder not yet trusted, while `claude --bg` refused such a folder. Any extra folder is trusted interactively before a `claude --bg` run depends on it.

**Undo.** The design does not count on `/rewind` to restore every file. On macOS, Linux and WSL with the sandbox on, it was changed to leave some files as they are and list them as skipped, so the developer reads that report after each rewind.